**To stop a Bedrock agent from fetching any URL found in server tool results, is `only` with an empty `tools` list the way it's expressed? I'm looking at `anthropic_beta_bedrock_agent` in Terraform.**

No, an empty list is rejected. Allowing no tool's results is expressed with "none". In the Anthropic Terraform provider's `anthropic_beta_bedrock_agent` data source, which reads a Managed Agents agent on Amazon Bedrock, the block `tools.agent_toolset_20260401.configs.web_fetch.url_sources.server_tool_results.only` is read-only and holds a `tools` list. The tools named in it are those whose results contribute URLs that may be fetched. The list must have at least 1 and at most 128 entries, with no two sharing a name. Server tool results here means results of the `web_search` and `web_fetch` tools.